**Get a Model** is an endpoint of the Claude Models API, reached with `GET /v1/models/{model_id}`. It retrieves one specific model, the one named in the `{model_id}` part of the path, and returns that model's information as a `ModelInfo` object. The HTTP method is GET, and on the Claude API the full URL begins with `https://api.anthropic.com`.

```
GET /v1/models/{model_id}
```